**Q: Am I right that a subpoena asking one of our employees to testify in someone else's case means we need to prep the witness, at least under the claude-for-legal approach?**

Yes. The subpoena-triage skill in Anthropic's litigation-legal plugin (claude-for-legal repository) classifies this as a third-party deposition subpoena, meaning someone wants an employee to testify, and it states that witness preparation is required. The skill also names scope, relevance and burden as the issues this type raises. A motion to quash, which asks the court to set the subpoena aside, is described as possible, so it may or may not be called for in a given case.